The Meeting SDK Unreal Guide in the partner-built Zoom plugin for Claude opens its practical guidance with a version check. Its first step reads: "Validate wrapper version alignment before coding." The wrapper in question is the Unreal Engine wrapper for the Zoom Meeting SDK, and the advice places this check ahead of writing any integration code.